**Reading a message that Anthropic flagged for review**

When Anthropic flags a message for an organization to review, that organization can fetch it, with both its request and its response, by calling `GET /v1/compliance/review/items/{item_id}` on the Claude API. One case calls for an extra header: for a message recorded with a user profile, the profile's ID goes in `anthropic-user-profile-id`. The beta endpoint that does this is called Get Review Item.